Live stats and a final report payload come out of the comprehensive diagnostics step of the Zoom Probe SDK. The app streams the stats as they arrive and waits for the report. According to the probe-sdk skill in the partner-built Zoom plugin for Claude, the call that starts this step, which follows targeted diagnostics, is `startToDiagnose`:

```js
startToDiagnose(jsUrl, wasmUrl, config, statsListener)
```